**Where to start when a connector won't connect**

A solo developer has built an MCP (Model Context Protocol) server for a recipe database. Adding it to Claude on claude.ai as a custom connector fails, and she has spent an evening changing settings at random. She is ready to file a bug.

Before filing an issue with Anthropic, she should run the diagnostic checklist for Claude MCP connectors. It covers the failure causes in the order Claude encounters them during a connection:

1. Public DNS resolution
2. Public reachability
3. No redirect
4. No WAF (web application firewall) block
5. Discovery metadata
6. Cross-host hint, for an authorization server on a different host
7. Collecting the `ofid_` reference ID

The first six steps test her setup. The seventh gathers the ID she needs if nothing turns up and she reports the failure.